An operations manager at a sporting goods brand has numbers scattered everywhere. Orders come through Shopify and Amazon, payments through Stripe, advertising runs on Meta and Google, and the bank, payroll and inventory records each live somewhere else. He wants to know whether one tool could pull these together so that he can work from a single chat.

The Finaloop plugin on the Claude marketplace addresses this case. According to its listing, Finaloop connects 1,000+ sources, and the examples it names are Shopify, Amazon, Stripe, Meta, Google, banks, payroll and inventory, which covers every system on his list. The listing says the purpose of connecting them is to let users run their business from a Claude conversation, and it describes the underlying data as "accrual-grade accounting data." The plugin's tools include one called open_integration_connection.